**Q: My Claude Code Stop hook blocks, Claude responds again, and the hook blocks again. How can the script tell that it caused the current round?**

Read `stop_hook_active` from the hook's JSON input. Claude Code sets it to `true` when it is already continuing because of a stop hook. Check that value, or process the transcript, so that you don't keep blocking on a condition that will never resolve. This script blocks on failing tests but lets Claude stop once a stop hook has already continued the turn:

```bash
#!/bin/bash
INPUT=$(cat)
if [ "$(echo "$INPUT" | jq -r '.stop_hook_active')" = "true" ]; then
  exit 0
fi
if ! npm test >/dev/null 2>&1; then
  echo "The tests still fail." >&2
  exit 2
fi
exit 0
```

Exit code 2 blocks the stop and sends the stderr text to Claude.